**Adding limits to the Kubernetes and Docker Compose recipes for self-hosted Claude Code**

A container that may hold four Claude Code sessions at once needs four times one session's resources: from the starting values of 4 GiB, a 2 CPU request and a 4 CPU limit, that is 16 GiB, 8 CPUs and 16 CPUs. Idle sessions count toward the four. The Kubernetes and Docker Compose deployment recipes for self-hosted environments (public beta, Team and Enterprise plans) allow four sessions and leave CPU and memory unlimited, so the operator supplies the limits. The multiplier is the value passed to the runner's `--capacity` flag.